# Pass it through or check it: data handling in the Anthropic TypeScript SDK

The CLAUDE.md of anthropics/anthropic-sdk-typescript mostly tells SDK code to pass values along as they are, with a short list of places where a check belongs.

| Situation | Pass it along | Check or refuse |
|---|---|---|
| Request contents | Media types, lengths and formats go to the API, which rejects what it doesn't support with an actionable error. | The client checks what the API never sees, such as a local file's size. A safety cap is configurable. |
| Value types | Type checking is left to the language's type checker. | A runtime check is used only where code can't go on without the type, such as an error code that must be a string to dispatch on. |
| Unrecognized data | New enum members, union variants and fields pass through untouched. | A permission or security decision treats an unrecognized value as a denial. |

The second row is the rule "Parse, don't validate." It doesn't cover a `null` check on an optional value, a value that decides a security or permission question, a tool runner parsing a model's tool input into the tool's declared type, or reading into an error body that may not be an object, where that read would otherwise throw. A contributor adding a check such as `typeof` names in the PR description what real input reaches it and whether the rest of the SDK checks the same value.

The third row matters most in streaming and middleware code, where a failure tears down the caller's response.

Outbound data gets similar treatment. A caller's request isn't merged, reordered or defaulted. API output reused in a new request travels as raw data, since a rebuild from typed properties loses what this version doesn't model. An empty list counts as a real value.